Seven Opus, four Sonnet and two Haiku models can sit behind a Swift app that uses Apple's Foundation Models framework. The Haiku pair is `claude-haiku-4-5-20251001` and `claude-haiku-5-5`. Sonnet is represented by `claude-sonnet-4-6`, `claude-sonnet-5`, `claude-sonnet-5-5` and `claude-sonnet-5-6`. The Opus entries are `claude-opus-4-5-20251101`, `claude-opus-4-6`, `claude-opus-4-7`, `claude-opus-4-8`, `claude-opus-5`, `claude-opus-5-5` and `claude-opus-5-6`. All thirteen appear among the supported models of Claude for Foundation Models, a package in beta on the Claude API.